**Can I remove the human reviewer from my image pipeline?**

*Claude Opus 5.6 has read our equipment inspection photos well in testing. Management wants pass/fail decisions fully automated through the Claude API.*

Keep the reviewer. Claude's interpretations of images should always be carefully reviewed and verified, and that applies most strongly to high-stakes uses like yours. For work that demands perfect precision, or that involves sensitive image analysis, don't use Claude without human oversight.

Good test results don't remove the known limitations of Claude's vision: counts and coordinates are approximate, and low-quality, rotated, or very small images can lead to mistakes or hallucinations. Let Claude produce a first reading, and have a person confirm it before a decision is made.